`/btw` in local Code sessions changed with Claude Desktop v2.42304.0 (2026-10-15): the command opens a side chat in a pane beside the session, and each side chat has a tab. The same version moved permission requests and questions out of the area above the message box and into the conversation. Neither change was in third-party deployments at that release.